**New to the streaming code in anthropic-sdk-ruby. Does every content block get built up from many small pieces, like text?**

Not all of them. The CLAUDE.md contributor guide for the Anthropic Ruby SDK warns that text-style appends are only one pattern. Some blocks arrive already complete in the `content_block_start` event. Others arrive as a placeholder followed by a single delta, and the guide names compaction as the example. Accumulator code, which assembles the streamed events into one message, has to allow for all three shapes. The guide counts this among the streaming assumptions that have each caused a bug in the accumulator at least once.